Nadia's Claude Code helpers often sit idle for fifteen minutes while a slow build runs, then pick up again. She is on a Claude subscription and assumed their cached prompts would survive the wait.

By default they don't last that long. Nadia uses Claude Code agent teams, an experimental feature enabled with `CLAUDE_CODE_EXPERIMENTAL_AGENT_TEAMS=1`, and her teammates use the in-process display mode rather than split panes. Requests from an in-process teammate fall outside the main conversation's cache TTL bucket, where TTL means how long cached content is kept. Such a teammate's prompt cache therefore holds for five minutes, and a Claude subscription doesn't change that.

To extend it to an hour, she sets `subagentPromptCacheTtl` to `1h`. The tradeoff is price: the API bills 1-hour cache writes at a higher rate.